**Claude Platform on AWS counts as a cloud platform for EFS**

Claude Platform on AWS is grouped with the cloud platforms when you offer Enterprise Frontier Safeguards (EFS) through a non-promptable offering, meaning one that reliably limits the instructions to Claude, the output, or both. To learn which end customers (your own customers) have to be eligible there, start with the requirements for promptable and non-promptable offerings, which set out the EFS rules for each kind of offering.